A brewery's batch-planning chatbot checks the size of every payload with the token counting endpoint first. For summary requests, the count matches the count of the same payload without the summary setting. One afternoon, during a slow inventory sync, the size check itself returned a 400 error.

Both results are expected with on-demand compaction, the Messages API beta (select models, header `compact-2026-09-04`) in which the `compaction` parameter asks Claude for a summary block. The token counting endpoint ignores that parameter, so including it changes nothing in the normal case.

There is one exception, involving async tools. When `messages` hold a `tool_result` block with `status: "running"`, a token counting request that sets `compaction` gets the same 400 error that a compaction request gets. Since the endpoint otherwise disregards the parameter, the brewery has no reason to include `compaction` in its counting calls.